**Do I have to switch thinking on when calling Claude through the OpenAI SDK, or is it automatic?**

That depends on the model. In Anthropic's OpenAI SDK compatibility layer for the Claude API, Claude 5 and later models and Claude Mythos Preview have thinking on by default, so leave the `thinking` field out of the request.

Other models, such as Claude Sonnet 4.6, need it set explicitly:

```json
{"type": "enabled", "budget_tokens": 2000}
```

That object is the value of `thinking`. The `budget_tokens` number has two bounds: it can be no lower than 1,024, and it must be smaller than your output limit, which is `max_tokens` or `max_completion_tokens`, depending on which of the two you set.